Two quiet weeks have passed, and Ravi, an operations manager, asks whether the trial of automated alert diagnoses can end now that the time has elapsed.

Elapsed time is not the test in the `oncall-setup` skill of Anthropic's oncall-kit. In Phase 4 (Install), Claude recommends a shadow period for the alert-watch routine, during which diagnoses post to a review channel or thread and are graded daily. Shadow exits on "evidence, not the calendar." Promotion to live follows the shadow-exit bar in `eval/replay.md`, the canonical source, which also covers the quiet-channel case: too few alerts means extend, not promote. If Ravi's channel saw too few alerts, the shadow continues. The handoff routine is treated differently, since it is a read-only weekly report and goes live immediately.